**Creating and listing user profiles from Go**

Creating a user profile and listing user profiles share one endpoint path, /v1/user_profiles, and differ in HTTP verb. A POST produces a single profile, which the Anthropic Go SDK (anthropic-sdk-go) hands back as `*anthropic.UserProfile` from `client.UserProfiles.New`. A GET produces a paginated result, typed `*pagination.PageCursor[anthropic.UserProfile]`, from `client.UserProfiles.List`. Neither method has a profile ID as a positional argument: the context and a params value are the inputs.

```go
// Signatures
client.UserProfiles.New(ctx context.Context, params anthropic.UserProfileNewParams) (*anthropic.UserProfile, error)
client.UserProfiles.List(ctx context.Context, params anthropic.UserProfileListParams) (*pagination.PageCursor[anthropic.UserProfile], error)
```